During code review, Tomasz flags a colleague's Python tool finder for a Claude application. The comment promises cosine similarity, but the code only multiplies vectors together, so he suspects a missing step.

The colleague followed the Claude Cookbook recipe "Tool search with embeddings" (November 24, 2025), and the line is correct. Cosine similarity measures how close two embedding vectors are in vector space, and texts with similar meanings have vectors that sit close together. SentenceTransformer returns normalized embeddings, and for those the dot product equals cosine similarity. One NumPy call is enough to score every tool against the query:

```python
query_embedding = embedding_model.encode(query, convert_to_numpy=True)
similarities = np.dot(tool_embeddings, query_embedding)
```

`tool_embeddings` has one row per tool, with 384 dimensions from all-MiniLM-L6-v2. The shortcut depends on normalization, which is the property Tomasz should confirm before he approves the change.